`extra_header_names` is an optional array of strings, or null, on the `inference_hooks_config_updated` activity returned by the Claude Compliance API at `GET /v1/compliance/activities`. It lists the names of the custom HTTP headers attached to every Inference hooks request after the change. Null means that this particular update did not change headers. Only names appear in the array: header values are write-only and are not recorded in the activity.